**What the `environment:` key does and does not do**

The `environment:` key in a GitHub Actions job is what allows that job to read an environment secret, such as the token for publishing to the MCP Registry (in preview). By itself it offers no protection. If the named environment is missing, GitHub creates it on first run with no protection rules, and the job keeps receiving ordinary repository and organization secrets. Security comes from saving the token as a secret on the environment and configuring its rules.

```yaml
environment: mcp-registry-publish
```